Two-legged OAuth, three-legged OAuth and M2M are defined in the terminology table of the `zoom-oauth` skill, part of the Zoom plugin for Claude. Two-legged OAuth has no user involved and is written as client ↔ server. Three-legged OAuth involves a user and is written as user ↔ client ↔ server. M2M stands for Machine-to-Machine and refers to backend services.